**Letter to a new teammate: four things about Claude refusals**

Welcome to the team. Before you touch our Claude API integration, here is what surprised most of us in the first month.

You won't find a switch for refusals. Safety classifiers check requests and responses, and when one declines, the response comes back with `stop_reason` set to `refusal` and little or no content. This behavior is always on in the Messages API and always on in Managed Agents. On the Claude API it has the status Available for the Messages API and Beta for Managed Agents, and each API covers select models only.

A refusal looks like success to our infrastructure. The HTTP status is 200, so it never enters the error rate, and error handlers and automatic retries let it pass. If you want to know how often users are declined, read the refusal count, which we keep as a separate number.

Fallback, which means sending the same request to another model, has to be wired in more than once. The chat endpoint having it does nothing for the nightly background worker, the retry handler, the subagents, or a tool that calls a model internally. Whenever you add a code path that calls Claude, give that path a fallback of its own.

Last, not every "no" is a classifier refusal. Claude can write an answer that declines in ordinary text. That is a different kind of decline, and fallback doesn't fire for it. When a user reports being turned down and you see no second model in the logs, look at `stop_reason` before you assume that the fallback is broken.